**Design note: what the `auto` evaluation trusts in Claude Managed Agents**

With the `auto` permission policy, the Managed Agents server decides for each tool call whether it runs, is denied, or pauses for approval, and one of those three always results. Its inputs are the call's arguments and the session's content so far. An application therefore shapes the verdicts through what it puts into the session, and the same tool can be allowed at one point and refused at another.

The server assesses session content as material. It does not obey it as instructions. It does, however, sort that content by origin.

**Counted as your intent.** Text in `user.message` events, and the description in a `user.define_outcome` event. Such text can lead the server to permit a call that it would otherwise deny. Some calls are rated high-risk no matter what you write.

**Not counted as your intent.** Tool results, fetched webpages, MCP server responses, and messages passed between session threads. The server is still able to read these, and their text can sway a decision, including in the direction of allowing a call.

The first category has a consequence for products that forward what end users type. Relayed text arrives through `user.message` or the `user.define_outcome` description, so the server takes it to be your intent, even if you consider that user untrusted. Their words can get a call allowed. For any tool that you would not let that end user run unreviewed, set the policy to `always_ask`, which holds each call until your client confirms it.